**Are there webhook sample repos published by Zoom itself, rather than community ones?**

There are. The `setup-zoom-webhooks` skill in the Zoom plugin (Anthropic's anthropics/knowledge-work-plugins repository) names four official samples by Zoom on GitHub:

| Type | Repository |
|---|---|
| Node.js | `zoom/webhook-sample` |
| PostgreSQL | `zoom/webhook-to-postgres` |
| Go/Fiber | `zoom/Go-Webhooks` |
| Header auth | `zoom/zoom-webhook-verification-headers` |

A Node.js developer would look at `zoom/webhook-sample`, and a Go developer using Fiber at `zoom/Go-Webhooks`. The PostgreSQL sample is `zoom/webhook-to-postgres`, and `zoom/zoom-webhook-verification-headers` is the one labeled header auth. The skill lists these four separately from its community repositories and from the multi-language samples by tanchunsiong.